**Claude Code hook events that can't be blocked**

Exiting with code 2 is how a Claude Code hook normally blocks, but a few events continue no matter what the hook signals. If the hook's standard error appears to the user alone and the session proceeds, that matches the behavior of SessionStart. If the standard error is disregarded and things proceed just the same, that matches Notification. Neither event is a place to put a hook that is meant to stop something.